**`inline_agents` set to disabled, once or twice, after a type change**

`inline_agents` lets a Claude Managed Agents (beta) agent use agents it defines itself, something the older `coordinator` type never allowed. To preserve the listed-agents-only behavior on `multiagent_20261001`, disable it under `subagents`. If dynamic workflows are on, disable it under `workflows` too and repeat the agents in `workflows.predefined_agents`. As a Python SDK argument:

```python
multiagent={
    "type": "multiagent_20261001",
    "subagents": {"type": "enabled",
                  "predefined_agents": [reviewer.id, test_writer.id],
                  "inline_agents": {"type": "disabled"}},
    "workflows": {"type": "enabled",
                  "predefined_agents": [reviewer.id, test_writer.id],
                  "inline_agents": {"type": "disabled"}},
}
```